Someone who wants to know which tools a Claude Code session called, what LLM (large language model) invocations it made, how many tokens it used, and what errors occurred can have those things captured as traces in OpenTelemetry (OTel) format. Capturing tool calls, LLM invocations, token usage, and errors this way is the job of the Dash0 plugin, made by Dash0.